Whether PR Steward starts is settled earlier than what it does. Before this Claude agent for GitHub pull requests reads any instructions, including a repository's `.claude/skills/steward/SKILL.md`, two of the author's settings on claude.ai are checked. One is the selected option for how much PR Steward does: **Off**, **Only when tagged**, **Act on its own** or **Customize**. The other, shown under **Customize** in **Settings > Code**, is the toggle named **Include your draft PRs**.